**Digest of the `tunnel` Helm chart, version `3.0.0`**

The Helm chart `tunnel` at version `3.0.0` is the chart in release 3.0.0 of the MCP tunnel stack for Claude Enterprise. Anthropic publishes a digest, a `sha256:` identifier, for each component of the release. For this chart the digest is:

```
sha256:0a37c8cdadc366611c92db24d0c13bb616484d036acf7454b1d275fe9d92aa17
```

The two images in the release have separate digests of their own.